# Troubleshooting cloud platform clients in the Claude API Rust SDK

**The project has no Bedrock client.** Cloud support in the `anthropic` crate is split by Cargo feature, one per supported platform, and each platform's client is found in `anthropic::platforms`. For Amazon Bedrock, run `cargo add anthropic --features bedrock`. To see how a given client is configured, open `src/platforms/<module>/mod.rs` in the crate.

**Default AWS or Google credentials are not picked up.** Check how the client was created. `Client::builder()` does not search for credentials. Begin with the platform's `Client::from_env()` or `ClientBuilder::from_env()`, which find the defaults:

```rust
let client = anthropic::platforms::bedrock_mantle::ClientBuilder::from_env()
    .region("us-east-1")
    .build()?;
```

**The code targets Claude Opus 5.6 through `bedrock_mantle`.** The client above is the wrong one for that model. Claude Opus 5.6 is among the models available only on `bedrock-runtime`, and those require the `anthropic::platforms::bedrock` module. Switch modules and follow the setup in `src/platforms/bedrock/mod.rs`.

**An application uses Claude 4.6 or an earlier model on Bedrock, and someone suggests downgrading the crate.** No earlier Rust release is available to pin for these models. Versions 0.0.x of `anthropic` are a community crate with a different interface, and the official SDK begins at 0.1.0. The fix is a header on the call: `.header("anthropic-version", "bedrock-2023-05-31")`. A `bedrock_mantle` client takes a different value, `.header("anthropic-version", "2023-06-01")`.